**Q: I'm new to product counsel work and inherited a setup of Anthropic's product-legal plugin. What do the risk calibration and marketing claims parts of the profile actually record?**

The `/product-legal:customize` skill in the claude-for-legal repository, which edits that profile, describes both. Risk calibration records how seriously your own company treats different issues, using three labels: "P0 blocker", "needs a real look" and "fine". It includes examples that anchor the labels, so each one has a concrete meaning at your company. The marketing claims area records four things: your posture on puffery versus substantiated claims, how comparative claims are framed, superlatives, and house rules for claims about AI features.